**Returning to a specific Claude Code session from a shell script**

To start a Claude Code conversation in a script and come back to exactly that one later, save its ID at the start. Run the opening `claude -p` call with JSON output, extract the ID with `jq -r '.session_id'`, and assign the result to a variable:

```bash
session_id=$(claude -p "Start a review" --output-format json | jq -r '.session_id')
```

The follow-up call then hands the variable to `--resume`:

```bash
claude -p "Continue that review" --resume "$session_id"
```